**Q: For a research agent, paying for the most expensive Claude model guarantees the best reports, doesn't it?**

It doesn't, so measure what the extra money buys on your workload. Anthropic compared models on the 44 DeepResearch Bench II tasks scored for every model, each at default effort on the Messages API.

Claude Opus 5.5 scored 2.4 points above Claude Sonnet 5.5 at 1.5 times the cost per task, so that step up bought something on those tasks. Claude Fable 5.2 cost 4.3 times as much as Sonnet 5.5 with no measurable gain in score. Against Opus 5.5, Fable 5.2 cost 2.9 times as much and scored 1.9 points lower. In this test, the priciest of the three did not score highest.